The stream-first pattern for Claude Managed Agents (beta) takes two TypeScript lines, and their order matters. Here `openStream` stands for a function that opens the session's SSE (Server-Sent Events) connection, and `sendMessage` stands for one that sends the user's message:

```ts
const stream = await openStream(sessionId);  // opens SSE connection
await sendMessage(sessionId, text);
```

Swapping the lines is a mistake, since events emitted before the stream opens never arrive on it.